The Risk Assessment and Assumption Analysis skill in Anthropic's Bio-Research plugin explains why it exists with two warnings. A project is problematic if it has a high-risk assumption that won't read out for more than 2 years, and a project that needs multiple miracles to succeed should be avoided or refined. The skill also describes a human tendency to stay in a safe local space, work laterally and delay facing existential risks, which it likens to an ostrich burying its head in the sand.